Building managers use a maintenance assistant to log repair jobs. One transcript shows a reply about a leaking radiator that contains something shaped like a tool call, printed as ordinary text, and no work order exists in the database. The assistant runs on Claude Opus 5 with `"thinking": {"type": "disabled"}`. The developer is considering a parser that spots such text and executes it by hand.

The behavior comes from having thinking off: in that mode Claude Opus 5 can write a tool call into its text rather than make a real call. It has two costs. The written-out call never runs, and it remains in the conversation history for later turns. The recommended fix is adaptive thinking, requested with `{"type": "adaptive"}` or by leaving `thinking` out, combined with a lower effort level in `output_config.effort`.